Yuki runs an unattended script that asks an agent to outline a data migration without changing anything. The outline arrives, and then the log shows the agent reaching for a tool called `ExitPlanMode()`, although no person is at a terminal to respond.

Her script uses plan mode in the Claude Agent SDK (`permission_mode="plan"`), where the agent plans without acting. The Claude Cookbook's chief of staff agent notebook, published September 12, 2025, described this behavior: the feature shone in Claude Code but was not yet fully adapted for headless SDK applications. The agent tried to call `ExitPlanMode()`, which is only relevant in interactive mode. The recommended way forward was to send a follow-up query with `continue_conversation=True`, so that the agent executed its plan in context. Yuki adds that second query to run once she is happy with the outline.